**What happens if the deploy hook doesn't run**

Suppose the PreToolUse hook guarding a Claude Code production deployment fails to execute. The release is refused, because the `release` tool is not on the production allowlist and `dontAsk` permission mode rejects anything that would need a prompt. Only an explicit allow from the hook gets a release through. Rolling back is still possible, since `rollback` was pre-approved as a runbook and stays allowlisted. This arrangement is what makes production fail closed.